`result.result.error.error` is where the TypeScript SDK places the API error for an `errored` result from Claude's Message Batches API. Its `type` guides the response. The value `invalid_request_error` marks a validation error to fix before retrying, while any other value is treated as a server error that is safe to retry. Below, `messageBatch` is the created batch.

```typescript
for await (const result of await client.messages.batches.results(
  messageBatch.id,
)) {
  if (result.result.type === "errored") {
    const apiError = result.result.error.error;
    if (apiError.type === "invalid_request_error") {
      console.log(`[${result.custom_id}] Validation error - fix and retry`);
    } else {
      console.log(`[${result.custom_id}] Server error - safe to retry`);
    }
  }
}
```